**Tunnel token: two ways it routes a compromise response**

**Tunnel token** is shown on an MCP tunnel's page, in place of a banner or a **Beta token**, when the Claude Enterprise organization has no access to MCP tunnels. During a compromise, what the token allows decides which steps apply:

- Its value can be shown: use the steps for "This is a beta tunnel."
- It can only be rotated: use the steps for a **Beta token**.